**Briefing: the Filesystem extension for Claude**

*What it is.* Filesystem is an extension listed in the Claude plugin marketplace at claude.com/marketplace/plugins/filesystem. Its one-line description reads: "Let Claude access your filesystem to read and write files." The filesystem in question is the user's local one, meaning the files and directories on the user's own machine. With the extension, Claude interacts with those files directly, and the access runs in both directions: Claude can read what is stored there and can also write to it.

*What it is for.* The marketplace listing names three kinds of task for which the extension can be useful: file management, data processing and the automation of repetitive tasks. The listing introduces them with "such as", so they are examples and not a closed set.

*How it works.* Claude acts through a set of tools that the extension provides. According to the listing, these tools can be used to navigate directories, read file contents, write new files and modify files that already exist.

*What it is built on.* Underneath, Filesystem uses the package `@modelcontextprotocol/server-filesystem`. The version given on the listing is v2026.7.4.

*How to get it.* The listing page has an "Add to Claude" link, which opens in a new tab.